Swift developers adding App Attest to an iOS or macOS app should plan for beta software. The OS 27 betas are required, and APIs might change before the beta ends. Configuration involves registering the app as an app integration in the Claude Console, copying its `clid_...` client ID, and supplying that ID to `.appAttest(clientID:)`, after which the app can authenticate to the Claude API from the device. The package that provides this is Claude for Foundation Models, found at github.com/anthropics/ClaudeForFoundationModels.